**Q: Say I'm away from my desk with just my phone, or I'm using Claude on the web. Can Claude still use that Cowork browser?**

Yes, on one condition. Claude Cowork's built-in browser lives in the Claude desktop app, and Claude can drive it from the web or from your phone as long as your desktop app is open and online. If the desktop app is closed or offline, that condition isn't met. For using Claude on the web without the desktop app, Anthropic's August 26, 2026 announcement said that Claude in Chrome, the extension that gives Claude access to your own browser, remains the way to give Claude a browser.